On Monday morning, dispatchers at a regional ambulance-parts distributor notice that Claude no longer has the order-lookup workflow in their Slack channel. The developer's own record is a text file that the deploy script appends to, and he isn't sure that it's complete.

Claude Tag keeps a record of its own. When the plugins of a Claude Tag Bundle change, an event is recorded in the Claude Tag Activity Feed. A Bundle gives Claude tools in the Slack channels and workspaces it's attached to, and its plugins add components such as skills, hooks and MCP servers. The Claude Tag Activity Feed events reference identifies the event that a plugin change records, so he can look for it there.

One likely cause is worth checking: an update through the Claude Tag API (beta, Claude Enterprise organizations only) replaces the whole list and removes every plugin left out of `plugin_ids`.